A carpool-matching app at a regional utility reads Claude Enterprise teams and roles without trouble, but a new step that fetches staff members' saved Claude instructions fails with 403 Forbidden. The likely cause is the scope on the Compliance Access Key. Claude's Compliance API divides these endpoints between two scopes. Listing or getting roles, and listing or getting groups, requires `read:compliance_org_data`. User preferences (a beta endpoint for Claude Enterprise organizations only) and group members require `read:compliance_user_data`. A key without `read:compliance_user_data` gets 403 Forbidden from `GET /v1/compliance/organizations/{org_uuid}/user_preferences`. The app will also list groups and then each group's members, so its key should be created with both scopes. An Admin API key (`sk-ant-admin01-...`) is no substitute, since it returns 403 Forbidden on these endpoints too.